Rafael started attending the weekly Model Context Protocol (MCP) sessions on agent workflow instructions and has a list of requests: move a meeting time, bump a proposal up the queue, widen the group's remit, and become a member. He doesn't know whom to ask for each.

In the Skills Over MCP Working Group (WG), the WG Leads decide several matters autonomously: meeting logistics and scheduling, proposal prioritization within the WG, and triage and closure of in-scope SEPs (MCP's numbered proposals), the last with a documented rationale. The Leads are Ola Hungerford, Peter Alexander, and Sambhav Kothari. Scope expansion is different, because it requires Core Maintainer approval. New WG Members are approved by WG Member sponsors. Rafael's meeting and priority requests go to the Leads, the wider remit needs Core Maintainer approval, and his membership depends on WG Member sponsors.